**Reading the `session.usage` event in Claude Managed Agents**

A Claude Managed Agents session is a running instance of an agent, and it can contain several threads working at once. The `session.usage` event is a snapshot of what the whole session has consumed so far. Its figures are cumulative rather than per-request.

The event holds five kinds of information:

- Token totals for the session to date.
- `list_cost`, an object of the form `{amount, currency}`, rounded to the nearest cent.
- `active_seconds`, the time the session has been active.
- `server_tool_use`, a set of counts for server-side tools.
- `budget`, an echo of the session's spending cap, present when a budget has been set.

Two of these fields need careful interpretation. The first is `active_seconds`. When threads run concurrently, the time in which they overlap is counted a single time. If two threads are both active during the same ten seconds, that stretch contributes ten seconds, not twenty. This is the number on which runtime cost is priced.

The second is `server_tool_use`, which contains `web_search_requests` and `web_fetch_requests`. The fetch count is informational only. Web fetch is not metered, so `web_fetch_requests` is currently always 0, and it cannot be used to learn how often an agent fetched pages.

You can receive `session.usage` in two places: the events list, read with `GET /v1/sessions/{id}/events`, and the session's Server-Sent Events stream at `GET /v1/sessions/{id}/events/stream`. A client that is streaming when a session reaches its budget cap therefore learns the final cost of that work from the stream itself, with no additional request. The individual streams of child threads do not include the event, so a cost reader has to listen at the session level.